A duration of zero means "no idle timeout" to the Go SDK's session tool runner, which executes allowed custom tool calls in a Claude Managed Agents session. The zero is written as `time.Duration(0)`, passed through `anthropic.Ptr`, and assigned to the `MaxIdle` field of the `anthropic.SessionToolRunnerOptions` value that `NewToolRunner` receives. In the example, `runCtx` is the runner's context and `runTests` is a custom tool.

```go
runner := client.Beta.Sessions.Events.NewToolRunner(runCtx, session.ID, anthropic.SessionToolRunnerOptions{
    MaxIdle: anthropic.Ptr(time.Duration(0)),
    Tools:   []anthropic.BetaTool{runTests},
})
```